The browser, connected apps like Slack and Google Drive, and a user's local files and folders are where day-to-day work already lives. An agent on the desktop that reaches the work in each of those locations is how Anthropic, in April 2026, described its product Claude Cowork.